**After an interrupted disconnect**

Should a ski-rental chatbot mark a resort as still fully connected when its unlink call ends in `503`? The developer assumed that a failed call changes nothing and planned to replay the saved request body byte for byte.

Both assumptions are wrong for the revocation endpoint of Claude Platform OAuth (beta). A `503` means the request didn't finish, and anything it ended stays ended. The retry uses backoff and the same parameters, but it needs a new client assertion, the short-lived JWT from the app's identity provider.

The retry finishes the rest of the work. Its list leaves out connections that the earlier request ended, so a reply like this might not show everything:

```json
{
  "revoked_connection_ids": ["ocon_01HV9Z"]
}
```

With `connection_id`, the retry can happen at any time. With `user_profile_id`, it should happen within a day.